A financial analyst runs several skills in Claude every day and suspects one of them eats most of her budget. She has a usage-based seat on a Claude Enterprise plan.

The "Spend by skill" section of Settings > Usage ranks her skills by estimated spend, and the same page shows her daily spend by product. Both appear only for organizations on usage-based billing, and both are hidden when the organization has turned off Member analytics, the setting that controls members' usage breakdowns.

She should read the ranking with two limits in mind. "Spend by skill" covers the current month through yesterday, so today's runs aren't counted yet. Its costs are estimates rather than what her organization is billed, which suits spotting the expensive skill better than reconciling accounts.